**Comparing the Tool Families of the MeisterTask MCP Server**

MeisterTask, a work management platform, appears in the Claude marketplace on claude.com as an integration through which Claude can create, search, and update tasks, projects, and notes. Its connector, the MeisterTask MCP server, lists tools whose names all begin with the prefix `mt_`. Sorted by the object in each name, they include the families below.

| Family | Listed tools |
|---|---|
| Batch | `mt_batch_execute` |
| Checklists | `mt_checklists_create`, `mt_checklists_list` |
| Checklist items | `mt_checklist_items_create`, `mt_checklist_items_update`, `mt_checklist_items_delete` |
| Labels | `mt_labels_create`, `mt_labels_list`, `mt_labels_update`, `mt_labels_delete` |
| Notes | `mt_notes_create`, `mt_notes_get`, `mt_notes_batch_get`, `mt_notes_list`, `mt_notes_delete`, `mt_notes_children_list`, `mt_notes_favorites_list`, `mt_notes_groups_list` |
| Note comments | `mt_notes_comments_create`, `mt_notes_comments_update`, `mt_notes_comments_delete` |
| Note discussions | `mt_notes_discussions_create`, `mt_notes_discussions_list`, `mt_notes_discussions_resolve` |

The families differ in the verbs that end their names. Labels carry four: create, list, update, and delete. Checklist work is split over two families, with create and list tools for the checklists themselves and create, update, and delete tools for the items on them.

Notes form the largest family in the table. Besides tools for creating and deleting, it has two retrieval tools, `mt_notes_get` and `mt_notes_batch_get`, and four listing tools, one general and three named for children, favorites, and groups.

Comments and discussions both sit under the `mt_notes_` stem. The comment tools share their three verbs with the checklist item tools, whereas the discussion tools are create, list, and resolve.